**Q: I typed `client.Messages.Create` in Go, copying our C# code for Claude. Is that not the method name?**

In the Anthropic Go SDK the method is `New`, and `Create` belongs to C#. The call that sends a Messages API request is written differently in each SDK:

- Python: `client.messages.create(...)`
- TypeScript: `await client.messages.create({...})`
- C#: `await client.Messages.Create(new MessageCreateParams {...})`
- Go: `client.Messages.New(context.Background(), anthropic.MessageNewParams{...})`

Your Go port needs more than a renamed method. The call takes a context as its first argument, which is `context.Background()` in the Claude API quickstart. The parameters type is `anthropic.MessageNewParams` where C# has `MessageCreateParams`. There is also no `await`: the TypeScript and C# calls are awaited, while the Go call returns `message, err`.